A blank screen from code that otherwise works, followed by several rounds of diagnosis, is what happens when Claude builds an explorer from the `@ebi-gene-expression-group/anatomogram` SVGs without two warnings. One is that the illustrations are invisible by default. The other is that optimization strips the UBERON ontology IDs that target each element. The remedy applies to any Claude build: if previous sessions or your own debugging revealed a quirk, include that troubleshooting note upfront in the prompt.